A single empty row is the divider between the last company and the first statistics row in a comparable company analysis, and its purpose is visual separation. A title row such as "SECTOR STATISTICS" or "VALUATION STATISTICS" is explicitly ruled out, so the Maximum row follows the gap directly. Both instructions are written for Claude in the comps-analysis skill, which is part of Anthropic's anthropics/financial-services repository on GitHub.